Consider a serializer that turns an old message's string content into one text block, trims its ends, omits a whitespace-only text block, emits keys in another order and relocates a `cache_control` marker. None of that invalidates replayed thinking on Claude Sonnet 5.5. If the same serializer collapses a double space in the middle of a sentence, that does register as an edit, because interior whitespace counts. These are the tolerances of the Claude API's preserved-thinking conversation check, mirrored by the Python diff script `prefix_diff.py`.